Two former classmates compare notes over coffee. One is counsel at a manufacturer and the other works at a law firm. Both use the `litigation-legal` plugin from Anthropic's claude-for-legal repository, yet only the firm lawyer has separate folders for each client, and the in-house lawyer wonders whether her setup is broken.

It is working as designed. Matter workspaces, which keep each client's or engagement's context apart, are off by default, and in-house users run at practice level only. There are two ways for them to turn on. They are enabled at cold-start, when the plugin is first set up through its interview, for private-practice users, which is how the firm lawyer got them. They can also be enabled by editing the `## Matter workspaces` section in the practice-level CLAUDE.md, the practice profile stored at `~/.claude/plugins/config/claude-for-legal/litigation-legal/CLAUDE.md`.